# Decision guide: Claude Code chat panel or CLI in VS Code?

Claude Code is available as a VS Code extension with a chat panel and as a command-line interface (CLI) that runs in a terminal. The choice isn't permanent. Conversation history and Claude Code settings are common to both, so a task begun in one can be continued in the other.

| Your need | Use | Reason |
| :- | :- | :- |
| The `!` shell shortcut | CLI | It exists only in the CLI. Run the CLI in VS Code's terminal. |
| A command that the chat panel lacks | CLI | Some commands are CLI-only. |
| Screen reader support without setup | Chat panel | It works as is on extension version 2.1.236 or later. |
| A screen reader in the terminal interface | CLI | Turn on the CLI's separate screen reader mode. |
| One diff tab of the files Claude edited this session | Chat panel | Review Session Changes isn't available in terminal mode. |

Terminal mode is the setup in which the Claude icon in the editor opens the CLI instead of the chat panel.

**Before choosing the CLI**, install the standalone CLI. Having the extension isn't enough, because its copy of Claude Code is for the chat panel and adds no `claude` command to any terminal, including the one built into VS Code. When the shell can't find `claude` after you install it, verify your PATH.

**Before relying on Review Session Changes**, know its limits. It requires Claude Code v2.1.334 or later, the diff tab it opens is read-only, and some files are left out, such as those that only shell commands changed.